**Which Haiku can operate a booking page?**

Dog owners use a pet-care app that should open kennel websites and look for free weekends. The developer's settings file holds a placeholder, "some Haiku model," and he has not yet decided which cloud will serve the requests.

Acting on live pages calls for the browser use tool, a client toolset that lets Claude navigate, read, and click in a browser that his backend runs. The placeholder has one possible value, because Claude Haiku 5.5 is the sole Haiku model listed for this tool. It leaves the hosting decision open: Claude Haiku 5.5 is available with the tool through the Messages API on Amazon Bedrock (bedrock-runtime), on Claude Platform on AWS, and on Microsoft Foundry (hosted on Azure). He selects it and adds one entry of type `browser_toolset_20260801`, with no `name`, to the request's `tools` array.